An Opus model is the recommended choice over Claude Sonnet 5.5 when the work is the hardest kind of long-horizon task. The recommendation is limited to that category. Claude Sonnet 5.5 still handles agentic coding and multistep tool use, starting at `medium` effort (the setting for how much the model thinks) on well-specified tasks and moving to `high` for harder or longer ones. At the most demanding end of long-running work, select an Opus model.